**Can Claude pick up its reasoning after thinking consumed the whole output limit?**

*On a tough problem, Claude spent my entire `max_tokens` on thinking and never got to an answer. Do I have to start over and have it reason from scratch?*

You don't have to. Resumable Messages is the feature for this case: when thinking uses all of `max_tokens`, it lets Claude continue the same reasoning in another request.

For future requests, remember that thinking and answer text share the `max_tokens` limit in the Claude API, and a `stop_reason` of `max_tokens` signals that they reached it. Raise the limit when a request needs that much reasoning, or lower effort when it doesn't.